Running Claude Opus 5 without thinking is possible up to and including effort `high`. At the `xhigh` and `max` levels, the Claude API answers such a request with a 400. A C# developer who hits this error can either lower the effort to `high` or below, or stop disabling thinking, which in the Anthropic SDK means removing `ThinkingConfigDisabled` from the request's `Thinking` property.